Single sign-on, like each other setting or practice that Anthropic recommends, appears as its own entry when claude.ai Security posture evaluates an organization. The entry has a display name, plus an identifier shared by all organizations, so the same identifier means the same recommendation wherever it appears. It can also hold what the value is now (`current_value`) and what Anthropic recommends (`desired_state`). Security posture calls such an entry a control.